`flatMap` is how content blocks of a `BetaMessage` are filtered by type in the Anthropic Java SDK. Applied to the stream from `response.content()`, the expression `contentBlock.toolUse().stream()` keeps the tool calls, while `contentBlock.text().stream()` keeps the text blocks. Once a tool loop has finished, this code prints Claude's final answer:

```java
response.content().stream()
    .flatMap(contentBlock -> contentBlock.text().stream())
    .forEach(textBlock -> IO.println(textBlock.text()));
```

`IO.println()` follows the JDK 25 style; on an earlier JDK, `System.out.println(...)` replaces it.